**`block_binding` rejected as an extra input**

*I've triple-checked the spelling and nested `block_binding` under `thinking`. The Claude API still answers 400, ending in `block_binding: Extra inputs are not permitted`. Does the field even exist?*

It exists, but it depends on a beta header. Sending `thinking.block_binding` without `thinking-binding-controls-2026-08-01` produces an `invalid_request_error` whose message ends in exactly that text, so check first whether the header is going out with the request.

There are three fixes: add the `thinking-binding-controls-2026-08-01` beta header, turn thinking on, or remove the `block_binding` field. If you keep the field and call Claude Sonnet 5.5 or Claude Haiku 5.5, use `thinking: {"type": "adaptive"}`, because `block_binding` works only with that setting on those two models.